**I'm setting up Claude Desktop on 3P for Bedrock and want to hit Test connection first, then pick from the models it finds. Does that order work?**

Reverse the order if you use in-app AWS sign-in or a named AWS profile (`inferenceBedrockProfile`). Add at least one model to your **Models** list first, because this credential type cannot discover models automatically. When you click **Test connection**, Claude Desktop on 3P completes the AWS sign-in if needed, then sends a short test request to a model from the **Models** list. The request goes through the app's Claude Code runtime, the component that runs Claude Desktop's sessions.